Retention in the Activity Feed of Anthropic's Compliance API runs for 6 years per activity. The starting point of the history is the moment the Compliance API is first enabled for the organization, and anything earlier is not backfilled. Access Transparency is the exception: an organization enrolled in it has those events recorded even while the Compliance API is off, so a few entries in the feed may be older than first enablement.